**Does "Restore this version" on a Claude Code group configuration take effect instantly?**

Not instantly. In Claude Code server-managed settings on an Enterprise plan, clicking **Restore this version** on a group configuration, or on the catch-all that covers members who match no group configuration, saves the chosen version's settings as the newest version. Members who receive that configuration pick up the restored settings within about an hour. Keys that apply only at the next launch are the exception: those wait until the member starts Claude Code again. The button appears once you open the configuration in **Organization settings > Claude Code > Managed settings**, select the **Advanced** tab, and choose a version from the menu beside `settings.json`.